A veterinary supply distributor has a Kubernetes cluster managed with Argo CD at headquarters and a plain Linux machine at its warehouse. A developer wants Claude to reach an inventory tool and wonders which environments can host a new install.

MCP tunnels in Claude Enterprise have two setup guides. "Set up with Helm" covers Helm, Argo CD, `kubectl apply` and Kustomize. "Set up with Docker Compose" covers deploying on a Linux host. For a new install, follow the chosen guide from its start.

At headquarters he would follow the Helm guide and use Argo CD. At the warehouse he would use Docker Compose. The method can affect certificates: deploying the tunnel stack (the tunnel software) with `kubectl apply` or Kustomize requires your own server certificate, meaning that you create the certificate authority and issue and renew the proxy's certificate.